**Has Claude Cowork changed how Airtree's first meetings with founders go?**

According to Partner Jackie Vullinghs, founder meetings are the clearest example of what the venture capital firm gained. Airtree meets thousands of companies every year, and it has a company research Skill in Claude Cowork, one of the Skills its staff built to automate routine tasks. Vullinghs told Anthropic that this Skill lets investors go deep from the very first conversation rather than spending it on introductions. On the broader question of what was newly possible, Vullinghs said that using Cowork hasn't changed what Airtree does, but it has changed what the firm can do with the time given back in the day.